**Q: As an admin, I figured setting a Teams tool to Always allow was harmless because someone always confirms a message before it goes out. Right?**

That assumption doesn't hold everywhere. If you set one of the Teams write tools in Claude's Microsoft 365 connector to Always allow, Claude may use it without asking anyone first in two situations. One is "Automatically approve" mode. The other is some scheduled tasks, such as a cloud scheduled task set to "Automatically approve" or a Claude Code routine. In those contexts, a chat message, channel post, or channel reply could go out with no confirmation. On Team and Enterprise plans, you can set each Teams write tool separately.